**Briefing: what `commit.md` in claude-agent-sdk-python permits and forbids**

**Subject.** The claude-agent-sdk-python repository from Anthropic defines a custom slash command for Claude Code in the file `.claude/commands/commit.md`. Its frontmatter, the settings block at the top of the file, describes it as "Create a git commit".

**The job.** Under the heading "Your task", the file tells Claude: "Based on the above changes, create a single git commit." The changes in question are the ones shown earlier in the same file. One commit is the requested result.

**How the work is to be done.** The file reminds Claude that it has "the capability to call multiple tools in a single response", and it asks for both the staging and the commit to happen in one message.

**Limits set in the frontmatter.** One line restricts the tools that the command may use:

```
allowed-tools: Bash(git add:*), Bash(git status:*), Bash(git commit:*)
```

The line names git add, git status and git commit commands and nothing further.

**Limits set in prose.** Two closing sentences narrow the task again. The first reads, "Do not use any other tools or do anything else." The second reads, "Do not send any other text or messages besides these tool calls." Together they rule out extra tools, extra actions and any written commentary around the tool calls.

**How the limits relate.** The restrictions appear in two places in the file. The `allowed-tools` line lists three git command patterns run through Bash, while the task text covers the number of commits (one), the number of messages (one) and the content of that message (tool calls only).